A site reliability engineer is about to have a coding agent change the systems that serve live customers, and he wonders whether an automated safety check means he can look away. Anthropic advises against it. In its August 7, 2026 article, Anthropic says it believes Claude Code auto mode reduces risk for most users, but that the mode relies on classification systems and therefore does not eliminate risk. Auto mode uses a classifier, in place of permission prompts, that is targeted at blocking irreversible, destructive, or outward-aimed actions, and it can miss some. On synthetic, adversarial attacks from Apollo Research, the miss rate after hardening was 7%, a figure Anthropic says should not be taken as the rate on real traffic. For high-stakes changes to production infrastructure, Anthropic still recommends reviewing Claude's actions yourself.